The Marketplace Publishing & ISV Guide in the partner-built Zoom plugin (Anthropic's knowledge-work-plugins GitHub repository) names six common reasons that Zoom Marketplace apps are rejected in review:

1. Excessive scopes, meaning more OAuth permissions than the app needs
2. Missing deauthorization handling
3. A broken OAuth flow
4. Poor error messages
5. Privacy policy issues
6. Non-functional features